**How the preserved-thinking check works on the Claude API**

Some Claude models tie their reasoning to the conversation in which it was written. This behavior is called preserved thinking, and it currently applies to Claude Fable 5.2, Claude Mythos 5.2, Claude Fable 5.1, Claude Mythos 5.1, Opus 5.5 and later, Sonnet 5.5 and later, and Claude Haiku 5.5. A harness, meaning the application code that assembles and resends requests, should keep its conversations with these models append-only: new content goes at the end, and what was sent earlier stays as it was.

The mechanism lives in the `signature` of each `thinking` block. The signature records which model produced the block, and it records the conversation that led to it in three parts:

- the top-level `system` prompt
- the set of `tools`
- every message that came before the block

When the application sends the transcript back on a later request, the API computes that record again from the request it received and requires it to match the one in the signature. An integration that alters nothing it has already sent, directly or indirectly, never notices that the comparison happens.

An integration that rewrites earlier turns between requests meets one of two outcomes. With `drop_block`, the reasoning after the edit point is lost. With `error`, the request fails.

A second test is independent of this one. The model check decides whether the model serving the current request can read a given `thinking` block at all. It becomes relevant when a conversation moves from one model to another partway through, and an unchanged history does not answer that question, because the conversation check and the model check ask different things.